An IT services manager has launched many single-purpose tools, yet staff forget them and still email him about broken laptops. Anthropic's article on how Slack builds human-agent teams recommends routing routine, transactional tasks to a general agent rather than asking people to remember a specialized tool. The method is to train an agent to tackle a repetitive task; the article's examples are filing a help desk ticket and pulling last week's metrics into a status update. It also gives a test for the agents already running: value should be felt, not mandated, and if people can't articulate what an agent is for, it may be time to retire it. The manager could move ticket filing to a general agent and ask staff to explain the purpose of each remaining one.